Mei is sketching a command-line assistant for a university library. A separate program already offers catalog tools, and her diagram has boxes for the user, her code and Claude. She is unsure where in the conversation her code has to reach out to that other program.

That program is an MCP server, and her code reaches it through an MCP client, the component that connects an application to the server. The Claude Academy course "Claude with Amazon Bedrock" highlights two key moments when application code uses the client. The first is to get the list of available tools, which the application sends to Claude. The second is to execute a tool on the server when Claude requests it. In the course's Python client class, these moments correspond to the methods `list_tools` and `call_tool`, so Mei's diagram needs an arrow to the client at each point.